**Timeline of a session in the OpenShell sandbox quickstart for Claude Managed Agents**

In this quickstart from anthropics/claude-quickstarts, a poller on your machine claims sessions from a self-hosted environment, and the script `on-work.sh` runs a worker inside an NVIDIA OpenShell sandbox for each one. The `start.sh` terminal shows the sequence.

**Before any session.** `./start.sh` checks the OpenShell gateway, builds the `shs-openshell` image and starts the poller. It stays running, and its last line when healthy is `polling env=env_...`.

**Session creation.** From a second terminal, `ant beta:sessions create` takes `--agent`, `--environment-id` and an `--initial-event` of type `user.message`. With `--transform id --raw-output` it returns only the `sesn_...` ID. The agent and environment IDs come out of `claude-lock.json` by way of `jq`.

**Sandbox creation.** The terminal prints `[on-work] session=sesn_... work=sesn_... sandbox=shs-... (creating)`, followed by one `dispatched tool` line per tool call. The sandbox name is also available with:

```sh
sandbox=$(openshell sandbox list --selector "session=$session" --names)
```

**About ten seconds in.** A single `stream disconnected; reconnecting` warning appears, and it is expected. OpenShell reloads its settings about ten seconds after each start and closes open connections.

**About 15 seconds after `(creating)`, on the failure path.** An exit here with `ControlSupervisorStartFailed` points to rootless Docker. Any non-zero exit from `on-work.sh` leaves the session stuck, because nothing retries that work item. Fix what it logged, then create a new session.

**When tool calls stop.** The agent's report is ready.

**About a minute later.** The worker prints `session idle after end_turn; stopping`, and `on-work.sh` prints `worker exited rc=0, stopping shs-...` and stops the sandbox.